`token_lifetime_seconds` is a federation rule setting that limits how long Anthropic access tokens last. For an Idira Secure Workload Access (SWA) workload, these are the tokens received in exchange for its JWT-SVID identity token through Workload Identity Federation and used to call the Claude API. The field sits at the top level of the rule, as in this excerpt:

```json
"oauth_scope": "workspace:developer",
"token_lifetime_seconds": 600
```